**Q: New to Claude here. I found a connector I want, but it's tagged "Community". What am I getting into, and is it safe?**

A Community connector was built by a third-party developer, not by Anthropic. Before it appeared in the Claude Connectors Directory, Anthropic screened it, but that screening stops short of an in-depth review.

Anthropic has no control over which tools a Community developer makes available. It can't promise that those tools will work as intended or that they will stay the same over time. The deciding question is therefore whether you trust the developer behind it: connect only if you do. For comparison, Verified connectors, shown with a checkmark, have had their tools tested by Anthropic for quality and compatibility.